A game studio connects Claude to its internal design wiki. Requests stop at the proxy, and the developer is unsure which address the wiki's name points to.

The studio uses an MCP tunnel in Claude Enterprise, and the proxy's log reads `IP validation failed`. The first step for this message is to find out what the hostname of the Model Context Protocol (MCP) server resolves to. If the server is named `docs-mcp.example.corp`, the command is:

```bash
dig +short docs-mcp.example.corp
```

Where the lookup runs matters. It belongs on the proxy's host, or, for a Helm install, in a pod inside the cluster. With the resolved address in hand, the developer judges whether it is legitimate. Only then should another address range be allowed, and IP validation stays on either way.